**Why might my self-hosted server be calling the model with my personal API key?** *I exported credentials for client testing, then ran `docker compose up` in the same window.*

That sequence explains it. Docker Compose passes certain variables from your terminal to the self-hosted Claude Managed Agents server, and the server uses their values for its model calls. Clear them in the terminal before running Compose commands:

```bash
unset ANTHROPIC_BASE_URL ANTHROPIC_API_KEY ANTHROPIC_AUTH_TOKEN
```

The key isn't the only value involved: a leftover base URL or auth token reaches the server the same way, so unset all three. Do this whenever you prepare a Compose terminal, including when you turn on the Files API, which is in preview.